Last quarter a solutions architect showed his colleagues four unrelated toy agents, and afterwards nobody could say which capability had caused which improvement.

The guided demo in the Claude Agent SDK workshop (the anthropics/agent-sdk-workshop repository, built on the Python SDK) addresses this problem. It lives in `01-guided-demo/` and consists of a single agent with three boolean toggles, meaning on/off switches for capabilities. Attendees flip one toggle, re-run the agent, look at the output, and then flip the next.

The task never changes. All four stages use the same company briefing, so the audience asks one question each time and watches the answer get progressively better. Because one switch changes between runs, each SDK primitive's effect is visible. After setup, he starts the demo with:

```
./workshop demo
```